**Q: Our staff uses a mix of AI tools. Anthropic's AI fluency training for teachers is presumably just Claude product tutorials, so it wouldn't help us much, would it?**

That assumption is mistaken. Anthropic describes its AI fluency material for pK-12 teachers as model-agnostic and practical, meaning it isn't tied to one AI model. The resources include AI Fluency courses co-created with Teach For America and a train-the-trainer module co-created with the American Federation of Teachers. The material covers which classroom tasks AI is suited for and how to use AI responsibly with students in mind. Anthropic presents these resources alongside Claude for Teachers, its free offering for US K-12 educators and districts.